At a physical therapy scheduling company, an engineer completed the Google Cloud account setup with his own work address. The company is about to sign the healthcare agreement for handling patient records, and its lawyer wants proof of the signing in her inbox too.

The agreement is Anthropic's Business Associate Agreement (BAA), accepted in the Claude Console for HIPAA readiness on Claude Models on Google Cloud (Anthropic managed). On acceptance, Anthropic emails a record to the address entered during account setup, which here is the engineer's.

To include the lawyer, he enters her address before accepting. One extra address is allowed, and it must share a domain with the account setup address. Had he used a public email provider for setup, no second address could be added. If any workspace has a customer-managed encryption key, Anthropic might not email the record, and the BAA should be downloaded from the card.